**Briefing: Claude Haiku 5.5 takes Haiku 4.5's place in the model selector**

**The announcement.** Anthropic published an entry in the Claude changelog on Oct 29, 2026 under the headline "Claude Haiku 5.5 replaces Haiku 4.5 in the model selector." The model selector is the menu in Claude where a person chooses which model to use. The entry was filed under the Individual account type, and it said that Claude Haiku 4.5 was leaving the selector that same day for users on the Free, Pro, and Max plans.

**The reach of the removal.** Three places lost the Haiku 4.5 option on those plans: chat, Claude Cowork, and Claude Design. Anthropic added that the removal included Claude Desktop and Claude Mobile, so the change applied in those two products as well.

**The effect on people using Haiku 4.5.** Some Free, Pro, and Max users had Haiku 4.5 set as their selected model when the removal took place. Anthropic moved those users to Claude Haiku 5.5. The company addressed them directly: "If Haiku 4.5 is your selected model, you're switched to Haiku 5.5, and nothing is deleted."

**What the menu looked like.** The image published with the entry showed the Claude model menu open, with Haiku 5.5 checked beneath Opus 5.5, alongside items labeled Effort and More models.